Elena is writing a tutoring agent for physics problems and wonders whether she must switch on reasoning herself. An older snippet in her codebase sets `maxThinkingTokens`, and she is unsure whether to copy it.

In the TypeScript Agent SDK, Claude's thinking and reasoning behavior is controlled by the `thinking` option, which takes a `ThinkingConfig` value. Its default is `{ type: 'adaptive' }` for supported models, so on such a model she gets that setting without writing anything. The default is defined only for models that support it. The `maxThinkingTokens` option is deprecated, and `thinking` is its replacement.

To make the choice visible to teammates, she can write the default out:

```typescript
query({
  prompt: "Explain why the pendulum's period changes",
  options: { thinking: { type: "adaptive" } },
});
```